Parcha CTO Miguel Rios Berrios credited the Claude Agent SDK with making the company's open-source intelligence research product possible. "The Agent SDK unlocked this capability—we literally would not have built this product without it," he said in Anthropic's customer case study. He added that the SDK lets Parcha reach every compliance person with a solution out of the box, and compared this to how coding agents put power into every engineer's hands.